**Q: I've practiced long enough to worry about unverified cites and accidental waiver. What safeguards does the employment-legal plugin claim to have?**

The README for Anthropic's Employment Counsel Plugin (`employment-legal` in anthropics/claude-for-legal) describes three guardrails:

- **Citation tagging.** Each citation is tagged by where it came from, so you can tell which ones came from a research tool and which ones need checking.
- **Conservative privilege marking.** Privilege markers are applied conservatively, in the README's words "so nothing waives by accident."
- **Confirmation gates.** Consequential actions, namely filing, sending and executing, require explicit confirmation before they go ahead.

These sit alongside the README's general rule that every output is a draft for attorney review and not a legal conclusion.